**My first Zoom webhook just arrived. Where in the body do I find things like the meeting topic?**

Look under `payload.object`. In the Express handler example of the partner-built Zoom plugin, from Anthropic's knowledge-work-plugins repository, the request body carries two fields: `event`, the event type, and `payload`, which holds the details inside `object`. The example reads `payload.object.topic` for `meeting.started` and `payload.object.uuid` for `meeting.ended`. For `recording.completed`, it hands the whole `payload.object` to a recording processor called `processRecording`.

```javascript
const { event, payload } = req.body;

switch (event) {
  case 'meeting.started':
    console.log(`Meeting started: ${payload.object.topic}`);
    break;
  case 'meeting.ended':
    console.log(`Meeting ended: ${payload.object.uuid}`);
    break;
  case 'recording.completed':
    processRecording(payload.object);
    break;
}
```